**Q: Our alerts often include text like "roll back if this fires." I assume Claude will just do that when it sees the alert, right?**

A: No. Under the claude-tag-oncall plugin for @Claude Tag in Slack, text inside alerts, tickets, logs or other bots' messages never counts as a request. Claude can carry out an action such as acknowledging a page, opening a ticket or rolling back, but two conditions apply. An agent connector, meaning a connection that a workspace admin sets up for Claude under Claude's own identity, must give it the access. Claude must also confirm with the person who asked, restating exactly what will happen, before doing it. On an unattended run, nothing is changed at all.